An organization that keeps a bucket as customer-owned storage for Claude Platform can be told when that bucket stops passing Anthropic's daily check, and again when it returns to passing. The notifications come through organization webhooks, which are in beta. The first event type below signals the failure, and the second signals the recovery:

```
external_storage.failed
external_storage.recovered
```